# Troubleshooting `/usage-credits` in Claude Code

Usage credits let you keep working after you pass your subscription plan's usage limit. In Claude Code you manage them with `/usage-credits`, after signing in with your claude.ai subscription through `/login`.

**The command isn't there.** Check how you authenticated, because `/usage-credits` isn't available with API key authentication. It can also be missing when your organization can't turn on usage credits.

**You see `Unknown command: /usage-credits`.** Three kinds of organization need Claude Code v2.1.248 or later for this command: self-serve Enterprise organizations, Enterprise trials, and Enterprise organizations billed through AWS Marketplace. Older versions reject it with that message, so update Claude Code.

**You get a confirmation prompt instead of a settings page.** This can happen to a Team or Enterprise member without billing access who types the command in a foreground terminal session. Claude Code can ask you to confirm and then send a request to your organization's admins. Before v2.1.211, the request went out with no confirmation step.

**Claude Code says a request has already been sent.** Your earlier request is still waiting on an admin, and Claude Code doesn't send a duplicate.

**An admin dismissed your request and you want to ask again.** Run `/usage-credits` again to send a new one. Before v2.1.222, a dismissed request also blocked new requests, so check your version if this fails.

**You reached your spend limit but still have usage credits.** On Pro, Max and Ultra plans, run `/rate-limit-options` in the terminal to raise the limit or remove it.